Somewhere between turns, a legal-drafting helper on Claude Fable 5.2 alters what it already sent, and its developer cannot tell at which moment the change happens.

The Claude API's preserved-thinking check binds each `thinking` block to three parts of the request, and a change to any of them invalidates the block. Logging a client-side digest of those parts on every request exposes the change: a hash of the canonical `system`, a hash of the name-keyed `tools`, and a hash of `messages` up to each replayed thinking block.

Reading the log in order, the developer looks for the request where the digest changed. That request is the one after the edit, so the code to inspect is whatever ran between it and the previous request. The method works without the `anthropic-thinking-prefix-mismatch` response header, but the digest does not name the line of code responsible.